A partner at an investment firm is preparing for a Monday meeting and wants to look up the firm's own records on a company without leaving the conversation she is having with Claude. Metal is listed for this purpose in the Claude marketplace on claude.com, under the tagline "Access your deal intelligence." The listing says Metal can be used to search a firm's companies, deals, documents, people, activities, lists and workflows. Those seven kinds of records span what she might need before the meeting: the company, any deal involving it, the related documents and the people connected to it. To start, she opens the Metal page at https://claude.com/marketplace/plugins/metal and selects "Add to Claude," which opens in a new tab.